A streaming client that wants to see thinking-block drops in the Claude API should read the `message_start` event, since the report sits on its `message` object. Waiting for the closing `message_delta` misses it on ordinary streams, because that event repeats the report only when the server fell back to another model partway through. The report is the `input_transformations` array, a beta feature enabled by `anthropic-beta: thinking-binding-controls-2026-08-01`.